An OAuth token or client secret stored for Claude Managed Agents (beta) can be written but can't be read back, because no API response includes it. Such secrets are vault credential values. They are an exception to CMEK (customer-managed encryption keys) on Claude Platform: agent configurations and sessions use the customer's key, while these values use Anthropic's.